A research assistant generates a workbook in Python, reads it back to check the averages, and finds every calculated cell empty. Anthropic's xlsx skill, in the anthropics/skills repository, explains the cause. The `openpyxl` library writes formulas as strings with no cached values, a cached value being the stored result of a formula. Until the file is recalculated, every formula cell reads back as `None` to anything that reads cached values, which includes `pandas`, `load_workbook(data_only=True)` and most previewers. For that reason the skill makes recalculation mandatory whenever a file contains formulas. The step is a script whose path is relative to the skill's directory:

```bash
python scripts/recalc.py output.xlsx [timeout_seconds]   # default 30
```

LibreOffice computes the formulas on a copy, and their values go into the file.